In Phase 4 (Architecture Design) of the Feature Development Plugin's `/feature-dev` command, from anthropics/claude-plugins-official, Claude is told to review the approaches produced by the code-architect agents, which each design with a different focus. It forms an opinion on which fits the specific task best, considering small fix versus large feature, urgency, complexity and team context. It then presents a brief summary of each approach, a trade-offs comparison, its recommendation with reasoning and the concrete implementation differences, and asks the user which approach they prefer.